Every request from Dmitri's real estate app starts with pages of home-written directions telling Claude how to lay out Word documents. The token bill is noticeable, and output quality still swings from one call to the next.

Claude Skills address this. A Skill packages instructions, code and resources, and Claude first sees only its metadata, meaning the name and description. The Claude Cookbook Skills tutorial of October 14, 2025, whose examples use `claude-sonnet-4-6`, compares three cases. Manual instructions cost 5,000-10,000 tokens per request with variable quality. A Skill's metadata alone costs minimal tokens. A fully loaded Skill costs about 5,000 tokens, paid when it is used. Both Skill cases are rated expert-level.

Dmitri can drop his directions and pass this to `client.beta.messages.create()` in the Anthropic Python SDK, along with the required code execution tool and the three betas `code-execution-2025-08-25`, `files-api-2025-04-14` and `skills-2025-10-02`:

```python
container={"skills": [{"type": "anthropic", "skill_id": "docx", "version": "latest"}]}
```